When creating a Managed Agents memory store on Amazon Bedrock through the Claude API beta, most inputs can be left out. A request may omit `backend`, `description` and `metadata` from the body, and the `anthropic-version` (string) and `anthropic-beta` (array) headers are marked optional too. The one body parameter that `POST /anthropic/v1/memory_stores` can't do without is `name`. This body adds an optional field to the required one:

```json
{
  "name": "User Preferences",
  "description": "Per-user preferences and project context."
}
```